A travel booking developer can't save a secret for an airline fare service. The error mentions a network rule, yet the setup that she's editing has no blocking rules at all.

She's seeing `credential_host_restricted` (status `400`) from the Claude Tag API, a beta for Claude Enterprise organizations:

```text
{allowed_hosts or auth.token_endpoint}: a network rule of the organization blocks requests to a host, or holds them for approval
```

"Network rule" is the message's name for a domain entry. On a credential request, the code means that such an entry blocks one of the credential's `allowed_hosts` or its `auth.token_endpoint`, or holds requests there for approval. The entry doesn't have to be in her Bundle: any Bundle counts, including one attached somewhere else. An entry that blocks only certain methods or paths triggers the error too.